An operations manager at a furniture wholesaler has built automations and skills around the company's accounting connection in Claude. He knows the connection is being phased out and is unsure whether to unplug the old one first or set up the new one first.

The listing for "[Retiring] Intuit QuickBooks" sets out the order in three steps:

1. Connect the replacement, which is "Intuit QuickBooks", or "Intuit Accountant Suite [Beta]" for accountants.
2. Once it is connected, migrate automations and skills.
3. Disconnect from [Retiring] Intuit QuickBooks.

Disconnecting is the final step, so the manager leaves the old connector in place until his automations and skills have been moved. The move has a deadline, since the retiring connector will stop working in January 2027.